**Where the public reference for Claude commerce agents lives**

A developer who wants to see a customer-facing shopping agent and a back-office merchant agent built on Claude can find both in one public reference. Each of the two roles is implemented three ways, on Managed Agents, on the Claude Agent SDK and on the Messages API. Four example verticals and one Claude Code plugin complete the set. That reference is the anthropics/commerce-agents repository on GitHub, whose CLAUDE.md guides agents working in it, commerce-builder plugin users included.